**My Go webhook endpoint receives several kinds of Claude Managed Agents notifications at one URL. I'm looking at `event.Type` to route them, as I do when listing session events. Same field?**

For webhooks, look one level deeper: the field to switch on is `event.Data.Type`. Session events returned by `client.Beta.Sessions.Events.ListAutoPaging` expose `Type` directly, which is probably where the habit comes from. A webhook event comes out of `client.Beta.Webhooks.Unwrap`, which verifies the signature with `ANTHROPIC_WEBHOOK_SIGNING_KEY` and parses the payload, and its kind is read from `Data`.

```go
event, err := client.Beta.Webhooks.Unwrap(rawBody, r.Header)
if err != nil {
    return
}
switch event.Data.Type {
// one case per kind of event that you handle
}
```

`rawBody` is the raw request body and `r.Header` is the request's headers. Routing happens after `Unwrap` has verified and parsed the request.